**Fixed headers for an MCP server in Claude Tag**

**Fixed headers** makes Claude send an API key or token in a request header to a custom MCP server, with nobody signing in. A Claude Tag admin selects **Fixed headers**, enters the header with a key or token from an account made for Claude, and clicks **Connect**. If Claude detects that the server needs no sign-in, the tab is named **No sign-in** instead, and the header belongs under **Additional headers (optional)**. When the key or token expires, replacing the value is the admin's job.